A geologist is looking for places where liquid could be stored deep underground. The records he needs are scattered among state offices and county systems, and pulling them together eats his weeks.

Charm Industrial has the same problem, since it stores carbon-rich bio-oil in underground wells and must choose sites from fragmented geological databases. Its approach is to have Claude assemble the fragmented data from state and county databases and use it to identify potential carbon storage sites. Anthropic's case study on Charm Industrial says this dramatically reduces the time needed for two tasks: evaluating new sites and preparing permitting documentation. The case study counts faster geological site research and permitting among Charm's headline results with Claude, though it gives no figure for the time saved.